**Q: I've been holding back on hooks in my Agent SDK project because I figured each one eats into the context window, the way tool definitions do. Should I keep them to a minimum?**

Context isn't a reason to avoid them. Hooks in the Claude Agent SDK, the callbacks that fire at points such as before a tool runs or when the agent finishes, execute in your application process. They don't run inside the agent's context window, so they don't consume context.

Tool definitions are different, since every one of them takes context space. If you're trimming a long-running agent, look at the tool list first. A `PostToolUse` callback that audits outputs, or a `PreCompact` callback that archives a transcript, runs on your side of that boundary in both Python and TypeScript.